**Q: I thought zero data retention was the only way to get Claude Code under Anthropic's BAA. Is there an option for Claude Enterprise organizations that don't have it?**

There is. Claude Code in the terminal (via Claude Enterprise sign-in) and Claude Code in the Code tab of Claude Desktop are eligible under the Business Associate Agreement (BAA) in either of two ways. One is zero data retention (ZDR), which is for qualified accounts. The other is the HIPAA configuration, which the Primary Owner applies to Claude Code (local mode) and Cowork (local mode) as a separate step from enabling HIPAA. The ZDR-only rule applies to a different setup, Claude Code used with a Claude Console API key.